**Once a `clear_at` reminder has been cleared, can I prune it from my message history?**

No. In the Claude Messages API, a system message with `clear_at: "next_user_message"` is turn-scoped (a beta feature, header `mid-conversation-system-clear-at-2026-08-21`). When a later user message appears, the message is cleared, meaning it stops rendering. It remains part of the conversation history, though, so resend it verbatim on every later request.

Three edits are off limits: removing it, changing when it clears, and regenerating its text from live values such as a new timestamp or token count. On models with preserved thinking, any of these makes every thinking block after that point fail the prefix check, and the request can come back with a 400 error. Store the message as you first sent it and replay that copy.